A mobile developer finishes a long explanation to Claude Code and ends it with "and when you're done, /code-review". Claude Code does not treat that as a command, and he wonders whether his installation is broken.

The cause is placement. Claude Code recognizes a command only at the start of a message, so a slash name in the middle or at the end of a sentence is not picked up as one. He should send the command as the first thing in a message.

Whatever follows the command name becomes its arguments, the input that the command works with. For example:

```
/code-review high 1234
```

Here `/code-review` is the command, and `high 1234` is passed to it as arguments, which in this case point the review at pull request 1234.